No difference exists between a Claude reply gathered from a stream and one fetched without streaming. When an Anthropic SDK's message-accumulation helper has collected all of a Messages API stream's events, the result matches the non-streaming return value. In PHP, the equivalent call is `$client->messages->create()`. Java and Rust both use `client.messages().create()`, C# uses `client.Messages.Create()`, and Go uses `client.Messages.New()`. In Python, the call is `client.messages.create()`. Either route ends in the same complete `Message` object.